**`text` as a modifier-key parameter**

`text` is optional on the click members, `left_click_drag` and `scroll` in the Claude API toolset `computer_toolset_20260801`, and there it names modifier keys. Accepted values are `shift`, `ctrl`, `alt`, `super` (the Command or Windows key), or several joined with `+`, such as `ctrl+shift`. The modifiers stay down only while that click or scroll lasts, whereas `hold_key` holds a key for a set duration. This shift+click can extend a selection:

```json
{ "name": "left_click", "toolset_name": "computer", "input": { "coordinate": [500, 300], "text": "shift" } }
```